**Cross-cutting concerns in a Claude application**

Some requirements belong to no single feature of an application. Logging, custom retries, request annotation and a fallback model for declined requests all touch many Claude API calls, and such requirements are called cross-cutting concerns. The Anthropic SDK handles them with middleware, also known as interceptors: code that runs before the HTTP client sends a request and again after the HTTP client receives the response. At those two points, a middleware can inspect or replace the request and the response respectively.

Logging shows the pattern in the Python SDK:

```python
from typing import Any

from anthropic import Anthropic, APIRequest, APIResponse, CallNext


def logging_middleware(request: APIRequest, call_next: CallNext) -> APIResponse[Any]:
    print(f"-> {request.method} {request.url}")
    response = call_next(request)
    print(f"<- {response.status_code}")
    return response


client = Anthropic(middleware=[logging_middleware])
```

The function inspects without replacing: it reads `request.method`, `request.url` and `response.status_code`, and returns the response that it received. Because it is registered on the client, no call site needs logging code.

Other concerns are narrower. To measure one call while the rest stay as they are, add middleware to that request alone:

```python
import time


def timing_middleware(request: APIRequest, call_next: CallNext) -> APIResponse[Any]:
    start = time.perf_counter()
    response = call_next(request)
    print(time.perf_counter() - start)
    return response


message = client.with_middleware(timing_middleware).messages.create(
    model="claude-opus-5-6",
    max_tokens=1024,
    messages=[{"role": "user", "content": "Hello, Claude"}],
)
```

This request is logged and timed. `client` itself is not modified, so its other requests are only logged.